Hana has added a package with several classes to the Anthropic Python SDK and wants users to be able to import them. A single wildcard line would be the quickest way to expose everything.

CLAUDE.md in anthropics/anthropic-sdk-python says not to add star imports. A package `__init__.py` imports each public name explicitly, so that the public surface is visible in review. Two forms are in use. A name can be re-exported like this:

```python
from ._client import Foo as Foo
```

Or it can be listed in `__all__`.

The guide also tells Hana which names belong there. Every type that appears in a public signature is re-exported, so a type that one of her public methods accepts or returns goes in. Internal helpers stay out of the public package.